# Decision guide: a Code session in Claude Desktop won't start

Claude Desktop v20.24353.0 (2027-01-05) made three changes that are worth checking when a Code session fails after the update. Work through the questions in order.

**Does a notice name a settings file?**
If so, that file is the cause. The release changed Code sessions so that they don't start when a settings file that turns the sandbox on contains a mistake that could hide the sandbox's limits. A missing comma is one such mistake. Open the file that the notice names and correct it.

**Is the session on an SSH host where your organization installs Claude Code itself?**
Compare the installed version with the requirement. From this release, SSH hosts needed Claude Code 2.1.359, and self-managed hosts were supposed to receive it before computers updated. While that version is missing, sessions on the host might not start. Add 2.1.359 to the host.

**Does the connection rely on a DSA key?**
DSA keys were removed from the built-in SSH client in this version. Replace the key.

**Is the server old enough to rely on a `diffie-hellman-*` key exchange?**
The built-in SSH client lost those exchanges too. Whether OpenSSH lost them depends on the deployment: the release removed them from OpenSSH on third-party deployments without the Enterprise Admin Console. Two fixes are available:

| Situation | Action |
|---|---|
| The server can be updated | Update it |
| The server stays as it is | Add `ecdh-sha2-nistp521` to `KexAlgorithms` in `sshd_config` |